**Get Artifact Activity endpoint (Claude API)**

`GET /v1/organizations/analytics/artifacts`, called Get Artifact Activity, is a Claude API organization analytics endpoint. It reports how many artifacts an organization created on one given day, broken out by MIME type. The response is the full (`artifact_type`, `is_shared`) cube, meaning the counts are bucketed by artifact type and by whether the artifacts were shared. The API key used for the call must have the `read:analytics` scope.

```bash
curl -G https://api.anthropic.com/v1/organizations/analytics/artifacts \
    -H 'anthropic-version: 2026-10-21' \
    -H "Authorization: Bearer $ANTHROPIC_API_KEY" \
    -d 'date=2026-09-01'
```